`ANTHROPIC_BASE_URL`, as set on the Kubernetes dispatcher of self-hosted Claude Managed Agents, can't be an address that redirects once you upgrade from 0.16.0 or earlier. The dispatcher manages sandboxes, and its new version doesn't follow redirects, so requests can fail. Set the value to your server's final address. Stop the dispatcher before you make the edit, because a running dispatcher can delete sessions' files when this value changes.